**Bundling a zip, a symlink or an MCP package in a plugin**

*Our plugin folder has `assets.zip`, a symlinked config and a `server.mcpb`. We normally password-protect archives. What will the Claude Enterprise Plugins API accept?*

Only the `.mcpb` survives. Packaged MCP servers (`.mcpb` and `.dxt`) are allowed, but an upload can't contain any file whose name ends in `.zip`, so unpack `assets.zip`. An archive can't include symbolic links and can't be encrypted, so replace the link with a real file and drop the password.

When creating a plugin or a version, you send either a single archive or a set of individual files. The archive must be a ZIP file with a name ending in `.zip` or `.plugin`, compressed with DEFLATE or STORE. Wrapping everything in one top-level folder is permitted.